Should a bike-fitting app fix how long Claude deliberates over a rider's measurements, or leave that to the model? The developer has one endpoint on Claude Sonnet 4.6 and another on Claude Opus 4.5.

The Claude API offers two modes. Extended thinking takes a budget that the developer picks: `thinking: {type: "enabled", budget_tokens: N}`. Adaptive thinking, `thinking: {type: "adaptive"}`, takes no budget and lets Claude determine when and how much to think. Adaptive thinking reliably performed better in Anthropic's evaluations.

Claude Sonnet 4.6 accepts both, with extended thinking deprecated there, so that endpoint is a candidate to switch. Claude Opus 4.5 belongs to the Claude 4.5 and earlier group, which supports only extended thinking. That endpoint keeps its `budget_tokens` until the developer migrates it to a more recent model.